`model`, `system`, `tools`, `mcp_servers` and `skills` are fields of the agent object in Claude Managed Agents (beta). They are set in `POST /v1/agents`, which the SDKs expose as `agents.create()`, and together they define the agent's model, system prompt, tools, MCP servers and skills. The call is made one time, not per run. Afterwards, two values from the created agent should be stored: `agent.id` and `agent.version`.